**Q: A developer on my team sometimes signs in to Claude Desktop with her personal account on a company laptop. I assumed our SSH host rules follow the device. Do they?**

Only if they're deployed to the device. `sshHostAllowlist` is the managed setting that limits the hosts that Code tab SSH sessions can connect to. When someone signs in to Claude Desktop with a personal account, or to another organization, Desktop doesn't get your server-managed list.

Keep a list on the computer as well, matching the server-managed one. Claude Desktop v3.1623.0 or later reads the key from both server-managed settings and Claude Code's MDM policy or managed settings file on the machine, so the list on the computer is the one that covers this case.